One span per request is what the Anthropic Python SDK contributes to an application's traces. For example, a Python service that sends requests to the Claude API can forward the span for each of them to its observability platform. The SDK emits these spans under one condition: the application has registered an OpenTelemetry tracer provider.